**Claude opens with a conversational line before my summary. How do I get only the answer?**

Add "do not preamble" to the prompt. The Claude Cookbook summarization guide says this is often a good idea for constraining the output to just the answer you want, without the conversational opening. Its multi-shot summarization prompt, sent to `claude-sonnet-5-5`, includes this line right after the document text:

```
Do not preamble. Wrap your entire summary in <summary></summary> tags.
```

According to the guide, the instruction is particularly important when the prompt contains no other instructions. The `<summary>` tags complement it, since your code can strip anything that appears before the opening tag.